**We added refusal fallback to our main chat endpoint for Claude. That covers the whole app, right?**

Only if that endpoint is the one place where your app calls the Claude API. A refusal is a response that a safety classifier declined (`stop_reason: "refusal"`), and fallback sends the declined request to another model. Each path that makes a model call needs its own fallback.

Go through the codebase and check four places: retry handlers, background workers, subagents, and any model calls made inside your tools. A tool that calls Claude to summarize a file, for example, is a separate request path from the chat call that invoked it. A refusal arrives with HTTP status 200, so error handlers and automatic retries on those paths won't catch it.